Claude API version `2023-06-01` changed streaming server-sent events (SSE) so that all events are named events rather than data-only events. It also removed the `data: [DONE]` event, which was unnecessary. Separately from the new SSE format, the version dropped two legacy values from responses, `exception` and `truncated`.